**A policy file refused for an unknown key**

One key that Claude Approvals does not recognize is enough for it to refuse a policy file. Write each key in lower case, and do the same for fixed values like `approves` or `observe`. Double quotes belong around purposes, patterns under `paths`, and conditions, as the `if` condition here shows:

```yaml
- { if: "claude/code_review = pass", verdict: { claude: approves, seats: 1 } }
```

These syntax rules hold in every part of `.claude/approvals.yml`.